Who processes the prompts and outputs sent to Claude through AWS depends on the offering. If Anthropic handles them as an independent data processor, the offering is Claude Platform on AWS. If AWS is the processor and Anthropic keeps no inference inputs or outputs, it is Amazon Bedrock, which falls outside Anthropic's Zero Data Retention program. Choosing between the two does not avoid model-specific retention: models designated as Covered Models, such as Claude Opus 5.6, carry their data retention requirement on either platform.